The Claude SDK tool runner, which automates the cycle of calling the Claude API, running tools and returning their results, ships in beta in seven SDKs: Python, TypeScript, Java, Go, Ruby, PHP and C#. Rust is not among them. A Rust developer uses a manual agentic loop instead, meaning application code makes the API calls, executes the requested tools and sends back the results.